**Briefing: audio without hardware in the Zoom Video SDK for Linux**

*Problem.* A headless Linux environment, for example Docker or WSL, lacks physical audio devices.

*Approach.* The Video SDK guide in the partner-built Zoom plugin, published in anthropics/knowledge-work-plugins, substitutes two software devices, a virtual speaker and a virtual mic. Both are applied before the session is joined, together with the audio connect option:

```cpp
session_context.virtualAudioSpeaker = new MySpeaker();
session_context.virtualAudioMic = new MyMic();
session_context.audioOption.connect = true;
```

*Incoming audio.* `MySpeaker` derives from `IZoomVideoSDKVirtualAudioSpeaker`. Share audio arrives at `onVirtualSpeakerSharedAudioReceived(AudioRawData*)` and mixed audio at `onVirtualSpeakerMixedAudioReceived(AudioRawData*)`. Per-user audio arrives at `onVirtualSpeakerOneWayAudioReceived(AudioRawData*, IZoomVideoSDKUser*)`, the only one of the three with a user argument.

*Outgoing audio.* `MyMic` derives from `IZoomVideoSDKVirtualAudioMic`, and the headless version implements four callbacks:

| Callback | Job in the example |
|---|---|
| `onMicInitialize` | Stores the audio sender |
| `onMicStartSend` | Sends PCM audio |
| `onMicStopSend` | Handles stopping |
| `onMicUninitialized` | Resets the sender pointer to `nullptr` |

*The send call.* The headless listing marks the sending step with a comment only. The guide's separate virtual audio injection example fills it in: it keeps the `IZoomVideoSDKAudioSender*` handed to `onMicInitialize`, loads PCM audio inside `onMicStartSend`, and calls `sender_->Send(audioData, length, 32000)`, where 32000 is the sample rate that example uses. There too, the mic is assigned to `session_context.virtualAudioMic` before joining.